The funding-digest skill of the S&P Global plugin in anthropics/financial-services, which builds a one-slide PowerPoint briefing on recent funding activity, is meant to trigger when a user asks for a deal flow summary, weekly recap, funding digest, transaction roundup or capital markets briefing. Its listed trigger phrases include "deal flow digest", "weekly funding recap", "deal roundup", "what happened in [sector] this week" and "capital markets update". Any periodic briefing request about deals, raises or rounds also counts as a trigger.